Without an eval, a drop in Claude API spend might be a real saving or a quality regression, and there is no way to tell which. Begin with baseline runs, fix the pass rate you need, and treat that number as a constraint while cost is the quantity being minimized. A model with lower token prices can still be the pricier option once extra turns and retries are counted, which is why the figure to compare is cost per completed task.